# Worked Example: Reviewing a Scribe Batch Configuration

A developer is preparing a batch job with the scribe skill of the Zoom plugin, the partner-built Claude plugin in Anthropic's `knowledge-work-plugins` GitHub repository. The job should write transcripts to storage and send a notification to the developer's service. This excerpt shows the values that the app actually reads:

```text
ZOOM_API_KEY=${ZOOM_API_KEY}
LANGUAGE=en-US
PORT=
S3_INPUT_URI=
S3_OUTPUT_URI=
WEBHOOK_URL=
```

Each line can be checked against the skill's environment-variable reference.

**`ZOOM_API_KEY` fails the check.** Its value is the literal text `${ZOOM_API_KEY}`, a shell placeholder that was never replaced by a real key. The reference warns that placeholders of this kind must not be treated as valid configured values.

**`LANGUAGE` and `PORT` need no change.** Both are optional common app variables. `LANGUAGE` is the default language code, and `en-US` is the example that the reference itself gives. `PORT` is the local server port and is not required.

**The two S3 lines most likely need values.** For batch jobs, `S3_INPUT_URI` and `S3_OUTPUT_URI` are usually required. The first points to an input prefix or file URI, and the second is the destination for output transcripts. The developer takes both from their own cloud storage path design.

**`WEBHOOK_URL` is optional, but this developer wants notifications.** The variable holds the callback address for batch notifications, so it should be filled with a public HTTPS endpoint under the developer's control.

The review produces three actions for these lines: replace the placeholder with a real key, fill in both S3 URIs, and supply the HTTPS callback address.